**A colleague's Claude stream has a token number in its thinking events and mine doesn't. What am I missing?**

*Same model, same `display` value, both streaming.*

Check for the beta header `thinking-token-count-2026-05-13`. Sending it adds an `estimated_tokens` field to streamed `thinking_delta` events, the deltas that carry thinking text. The field sits inside `delta`, next to `thinking`:

```sse
event: content_block_delta
data: {"type":"content_block_delta","index":0,"delta":{"type":"thinking_delta","thinking":"","estimated_tokens":150}}
```

Here the event has no thinking text and reports an estimate of 150 reasoning tokens. The feature is in beta. Claude Opus 5.6 and Claude Sonnet 5.6 send estimates with any `display` value, and other models send them with any value except `"summarized"`.